**Which data terms cover our prompts if Claude apps gateway forwards them to the Anthropic API?**

Your existing data-handling agreement does. With Claude apps gateway, inference data (prompts and completions) travels from the Claude Code CLI to the gateway and on to an upstream, meaning the model provider you configure. When the Anthropic API is one of those configured upstreams, the agreement your organization already has applies to that inference path. For data residency questions, start by listing your upstreams, because they decide whether model requests reach Anthropic. Anthropic processes requests sent to the Claude API, Claude Platform on AWS, Claude Models on Google Cloud (Anthropic managed), and Microsoft Foundry.